**Graph-grounded answers compared with ungrounded ones**

A graph-grounded answer, in the Claude Cookbook's knowledge graph guide, is one that `claude-sonnet-5-5` produces from serialized graph edges supplied in the prompt. Its advantage is traceability: every claim cites an edge that was extracted from a specific document. An ungrounded answer to the same question draws on the model's pretraining and may be correct when the subject is famous, as Apollo 11 is. For a private corpus that Claude has no prior knowledge of, the grounded answer is the only one that works at all.